**`WorktreeCreate` hooks and JSON in Claude Code**

A `WorktreeCreate` command hook in Claude Code can't return JSON, because Claude Code reads its stdout as the worktree path. As a result, it can't use `terminalSequence`, the JSON field that asks Claude Code to emit an escape sequence such as a desktop notification, window title, or bell. An HTTP `WorktreeCreate` hook is different: it returns JSON and can include the field.